**Q: Coming from another vendor, I planned around a daily request quota. How big is the daily allowance on the Claude API?**

Plan around the minute instead. Claude API rate limits are expressed per minute, in two units: requests per minute (RPM), which counts calls, and tokens per minute (TPM), which counts tokens. Your usage tier sets a maximum for each, so both call frequency and token volume matter when you size a workload. The API applies these limits with a token bucket algorithm, which the Rate limits documentation at `https://platform.claude.com/docs/en/api/rate-limits` describes in detail.

The longer-horizon control is the spend limit, a maximum monthly cost for API usage. To measure a message's tokens before sending it, call the Token Counting API (`POST /v1/messages/count_tokens`).